**Q: Just checking before I design around it: `@zoom/rtms` can give me each Zoom participant's audio separately, and I get some say over chunk length?**

Yes on both counts. In the audio parameters described by the partner-built Zoom plugin's RTMS SDK Quickstart, `dataOpt` chooses the stream layout: 1 gives a mixed stream, and 2 gives multi-streams, one per participant. The `duration` field sets the chunk size in milliseconds, within two limits: it must be a multiple of 20, and it can be at most 1000. Values such as 20, 100 or 1000 satisfy those rules, while 50 and 1200 do not. The quickstart's example passes `dataOpt: 2` and `duration: 20` to `client.setAudioParams` before joining.